**New to this: which folder does the self-hosted Stop hook look at, and will it nag Claude in a scratch directory with no remote?**

The reference `Stop` hook script for Claude Code self-hosted environments (public beta on Team and Enterprise plans) runs when Claude finishes responding and inspects the directory named by `$CLAUDE_PROJECT_DIR`. It says nothing in two cases. When that directory isn't a git repository, there is nothing to nudge about. When the repository has no remote, a request to push can't be satisfied. These lines in `stop-hook-nudge.sh` exit before any check for uncommitted or unpushed work:

```sh
d="$CLAUDE_PROJECT_DIR"
git -C "$d" rev-parse --git-dir >/dev/null 2>&1 || exit 0
[ -z "$(git -C "$d" remote 2>/dev/null)" ] && exit 0
```